**Q: The job needs our codebase plus a reference PDF that lives outside the repo. Same mechanism for both in Claude Managed Agents?**

No, each has its own resource type.

The codebase goes in as a `github_repository` resource, which puts the repo on disk. You give it the URL and, optionally, a `mount_path` and a `checkout`. The token is supplied later, at session setup.

The PDF goes through the Files API. Upload it, then attach it using the file's ID and a path to mount it at, in this shape:

```
{type: "file", file_id, mount_path}
```

A file attached this way is read-only, which suits reference material. One warning about the repo: the mount is filesystem-only, so opening a pull request also requires the GitHub MCP server.